An auction house's Rails app drafts lot descriptions from appraisers' notes. Its developer has always created a key in the Claude Console and pasted it into the app's secrets, and she plans to repeat that habit now that the company subscribes through AWS.

Claude Platform on AWS, the Anthropic-operated Claude API billed through AWS Marketplace, issues its API keys somewhere else: they are generated in the AWS Console, whose service page has an **API keys** entry in the sidebar. The Claude Console does not create them. A key is also optional, because requests can authenticate with AWS credentials instead. If she chooses a key, she needs IAM permission for the `aws-external-anthropic:CallWithBearerToken` action.

The client changes too. The Anthropic SDK has a separate client class for this platform, in beta. In Ruby it is `Anthropic::AWSClient`.